**I understood that a budgeted Claude Managed Agents session can overshoot by one model request per thread at most. Does that still hold if my agent uses async tools?**

With async tools the overshoot can be larger. The session budget, a hard spend cap set at session creation, is checked before each model request. The request that crosses the cap completes, which explains the figure of one model request per running thread. Async tools add another path: scripts and calls that are still open when the cap is reached can continue. The session's cost can therefore climb further past the cap than that one-request allowance suggests.